**PINECONE_API_KEY**

`PINECONE_API_KEY` is the environment variable that holds the Pinecone API key required by the Pinecone plugin for Claude Code, the plugin that integrates the Pinecone vector database. The variable has to be set before Claude Code is started. According to the plugin's marketplace listing, users can sign up for a free account at pinecone.io to get started.

```
PINECONE_API_KEY
```